**I've seen two errors from Claude in Slack this week: "The API rejected the request as invalid, so I couldn't finish this turn. Mention me to retry." and "Something went wrong starting a session. Try again in a moment." Do they need different fixes?**

They describe different moments, but the retry is the same. In Claude Tag, the first behaves like the catch-all error "Something went wrong and I couldn't finish this turn. Mention me to retry.": a turn began and then stopped mid-task. The second means the session never started at all.

For either one, mention `@Claude` in the same thread. A turn that stopped mid-task picks up where it left off. When the mid-task error repeats on every retry, give feedback from the thread where it happened.